Renamed or newly required interfaces in the Zoom Meeting SDK for macOS can be found by comparing the API reference map. Alongside that comparison, feature-level tests should be run again on the breakout, share, annotation and AI companion modules. The Zoom plugin for Claude, located at `partner-built/zoom-plugin` in anthropics/knowledge-work-plugins, recommends these two steps in its macOS troubleshooting guide under the name "Version drift".